**Shortest deny that freezes workspaces?**

*Claude Platform on AWS. Want zero workspace changes from a CI role. Smallest list, please.*

Three actions block every write route under `/v1/organizations/workspaces`:

```text
aws-external-anthropic:CreateWorkspace
aws-external-anthropic:UpdateWorkspace
aws-external-anthropic:ArchiveWorkspace
```

The third is the one a wildcard guardrail misses. Workspaces can be archived but not hard-deleted, and a policy that denies `aws-external-anthropic:Delete*` does not block `ArchiveWorkspace`. A CI role under that wildcard deny could still call `POST /v1/organizations/workspaces/{id}/archive` if it is allowed the action. `GetWorkspace` and `ListWorkspaces` are reads, so they can stay off this IAM deny list.